**Q: I'm testing a skill with `claude -p` and never get a prompt to approve its script. How do I let it run?**

In Claude Code, running a skill's script counts as a Bash tool call, and that requires your permission. `claude -p` can't stop to ask, so you grant the permission on the command line with `--allowedTools`, giving the script's absolute path:

```text
--allowedTools "Bash(python3 /path/to/my-plugin/skills/render-chart/scripts/render.py *)"
```

Replace the example path with your script's real location. The absolute path is needed because that's how Claude runs the script, and `Bash()` rules are matched against the whole command line. Don't put a wildcard ahead of the path, as it would approve more than you intend.